**The green checkmark after saving a Team Chat bot's endpoint**

A green checkmark in Zoom Marketplace tells a developer that Zoom has validated the Bot Endpoint URL, the webhook address of a Team Chat bot. The check is triggered by clicking Save on the endpoint settings, and the checkmark shows only when it passes. The chatbot setup example in the partner-built Zoom plugin, part of Anthropic's knowledge-work-plugins repository, names what Zoom sends to the bot's server at that moment: an `endpoint.url_validation` request.